An empty transcript after a file edit doesn't mean that a Claude Code plugin's hook failed to run. Debug logging can show whether it did, and so can the script's own effects, for example a file that a formatting script has reformatted. The silence is normal for one specific case: a hook on the `PostToolUse` event that finishes with exit code 0 leaves nothing in the transcript.